**`classifier_verdict` and the calls it skips**

`classifier_verdict` is an attribute of `claude_code.tool_decision`, the OpenTelemetry event Claude Code logs when a tool call is accepted or rejected. It requires v2.1.301 or later and records the auto mode classifier's verdict. The attribute is left off in several cases:

- An allow or deny permission rule decided the call.
- Claude Code approved the call in auto mode without asking the classifier.
- In Code Mode, the classifier's review of the code covered the call.
- The user answered the prompt that Claude Code showed after repeated blocks.